Renaming a host is the wrong fix when tokens and credentials depend on its name. On Docker Compose, upgrading self-hosted Claude Managed Agents from 0.17.0 or earlier breaks resolution of names that have no dot, like `proxy`. For most outside hosts you switch to the fully qualified name. The exceptions are names in a vault credential, an `issuer_url`, or a URL used by an existing session. Those stay as they are, and `docker-compose.yml` maps them to their addresses for `cma-server` and any `cma-egress` service through `extra_hosts`.